Writing `Value` directly inside the struct literal is the right shape for two settings of the Claude API's beta tool-result clearing edit, `BetaClearToolUses20250919EditParam`, in the Anthropic Go SDK. Those two are `Keep` (`anthropic.BetaToolUsesKeepParam`) and `ClearAtLeast` (`anthropic.BetaInputTokensClearAtLeastParam`). `Trigger` has one more layer, because its number sits in an inner struct chosen through a union, `anthropic.BetaClearToolUses20250919EditTriggerUnionParam`. The edit requires the beta `context-management-2025-06-27`.

```go
Keep:         anthropic.BetaToolUsesKeepParam{Value: 3},
ClearAtLeast: anthropic.BetaInputTokensClearAtLeastParam{Value: 5000},
Trigger: anthropic.BetaClearToolUses20250919EditTriggerUnionParam{
    OfInputTokens: &anthropic.BetaInputTokensTriggerParam{Value: 30000},
},
```